# Glossary of identifiers: Anthropic Java SDK 2.52.0 through 2.58.0

Each entry names a feature of the Anthropic Java SDK and the release that introduced it.

**`mid-conversation-tool-changes-2026-07-01`.** This beta was added in 2.53.0 (2026-08-07). The date inside the name is earlier than the SDK release that added it.

**`output_behavior`.** Release 2.54.0 (2026-08-13) added this setting to dream creation. It selects between two outcomes: a new memory store is created, or the input store is updated in place. Support for dreaming itself had arrived in 2.49.0 (2026-07-16).

**`StructuredOutputConfig`.** This client class came in 2.54.0. It serves code that defines structured outputs with a `Class<T>` and also needs other output options.

**`tool_change`.** These events were added in 2.52.0 (2026-07-24), alongside tool addition/removal blocks.

**`updates`.** This thinking display mode was added in beta by 2.58.0 (2026-08-26).

**Fallback options.** Version 2.52.0 widened the client-side fallback credit token types and introduced a server-side fallbacks default option. Server-side fallbacks on refusal, and client-side fallbacks middleware for API providers that lack them, dated from 2.39.0 (2026-06-09).

**Union accessors.** A union type holds one of several variants, and a discriminated union carries a value that says which. Version 2.53.0 supplied accessors for properties that the variants share. Version 2.54.0 then supplied a typed enum accessor for the discriminator.

**Vertex base URL.** Overriding the base URL for Vertex was allowed from 2.54.0 onward.